Months of smooth running end abruptly for a vineyard's harvest-tracking agent. Nobody deployed anything, yet tool calls fail and the relay's log shows this:

```
tls handshake failed
```

For MCP tunnels on Claude Platform, a research preview feature, that entry in the proxy's log means Anthropic rejected the proxy's certificate during inner TLS, the TLS layer that runs from Anthropic to the proxy. A failure that arrives without any change makes one check a natural starting point: verify that the server certificate has not expired.

If the dates are still valid, two other checks remain. The certificate's Subject Alternative Name must match `*.<tunnel-domain>`, and the CA that signed it must be registered with Anthropic for this tunnel.